**Q: Python Agent SDK. The Claude Code process died mid-run. How do I get the exit code and error output?**

Catch `ProcessError`. The Python Agent SDK (`claude-agent-sdk`) raises it when the Claude Code process fails, and it subclasses `ClaudeSDKError`, the base class for all SDK errors. Two attributes hold the details: `exit_code`, typed `int | None`, and `stderr`, typed `str | None`. Both default to `None`, so check them before you compare or print them.

```python
# inside an async function
try:
    async for message in query(prompt="Create a Python web server"):
        print(message)
except ProcessError as e:
    if e.exit_code is not None:
        print("exit code:", e.exit_code)
    if e.stderr is not None:
        print("stderr:", e.stderr)
```